**Q: My guess is that the agent which manages the other agents in Shahboz Ibragimov's Nakama fleet gets the larger model. True? And how are the rest split?**

True. As of his October 16, 2026 post, the Anthropic Japan business development representative ran the coordinator on Opus, the larger model. He said it needs judgment most, since it edits the other agents' instructions and one bad edit would reach every agent. Sabaki, which triages his leads, and Nokori, which summarizes meetings and drafts follow-ups, also ran on Opus because their work needs more judgment. Furiwake, which routes inbound leads, and Shoudan, which updates Salesforce opportunity records, ran on Sonnet, the smaller model, because they follow a written rulebook. In his view, an agent whose job is well defined may not need the most capable model.